**Two kinds of 400 keep appearing in our logs since adopting Claude message threads. How do I tell them apart?**

Both relate to which fields a continue request may carry in this Claude API beta. A continue request is the follow-up call with `"thread": {"type": "continue", "previous_message_id": "<previous id>"}`.

The first kind comes from `system` or `tools`. They are create-only, so their presence on a continue request returns a 400 error, even when the value is `null`. Remove the keys entirely.

The second kind has the code `thread_fingerprint_mismatch`. It means a fixed field, such as `model`, `thinking`, or `tool_choice`, has a different value than it had on the create request. The error message names the differing fields, so restore those values, or start a new thread if the change was intended.